**I figured we'd have to opt in before our staff could use auto mode in Claude Cowork. Is that right? And if we'd rather they didn't have it, can we hide it?**

No opt-in is needed. On Team and Enterprise plans, the organization setting **Allow "Automatically approve" mode** is on by default, so members of your organization can use "Automatically approve" (auto mode) in Cowork unless you turn the setting off. To take the mode away, go to Organization settings > Capabilities and switch that setting off. Once it's off, "Automatically approve" no longer shows up in your members' mode selector, so they can't choose it.